**Ending generation and reading the output in the Claude XML agent**

Generation in the Claude Cookbook's LangChain XML agent (Python tutorial of March 14, 2024, langchain 0.1.11, model `claude-opus-5-5`) is set to stop at either `</tool_input>` or `</final_answer>`, the tags that close a tool's input and the final reply. What the LLM produced is then parsed. The stop instruction is attached to the model object `llm` with `bind`, and parsing falls to `XMLAgentOutputParser` from `langchain.agents.output_parsers`:

```python
from langchain.agents.output_parsers import XMLAgentOutputParser

llm.bind(stop=["</tool_input>", "</final_answer>"]) | XMLAgentOutputParser()
```